**When printed fingerprints miss a CA an MCP tunnel still uses**

An install that has connected to a Claude Enterprise MCP tunnel may print no certificate authority (CA) fingerprint, or one an Owner can't find under **Certificates**. Separately, after a lost CA or a failed or incomplete replacement, a proxy, even on an added host, might keep serving the old server certificate. Either situation calls for taking the old fingerprint from your records and listing it as in use. If no record exists, hold off on all revocation and reach your Anthropic account team. This is the "Add an old CA that is still served" step, valid for research preview tunnels from release 3.0.0.